**Plugin data management (Claude Code plugins)**

Plugin data management is a Claude Code command pattern that stores plugin-specific data inside the plugin directory, which `${CLAUDE_PLUGIN_ROOT}` resolves to. Anthropic's plugin-dev command-development reference recommends it for commands that need persistent data storage. Its example analyzes the file named in the first argument, creates a `cache` folder and writes the date to `last-run.txt`:

```markdown
---
description: Save analysis results to plugin cache
allowed-tools: Bash(*), Read, Write
---

Cache directory: ${CLAUDE_PLUGIN_ROOT}/cache/

Analyze @$1 and save results to cache:
!`mkdir -p ${CLAUDE_PLUGIN_ROOT}/cache && date > ${CLAUDE_PLUGIN_ROOT}/cache/last-run.txt`

Store analysis for future reference and comparison.
```